**Only 20 agent versions came back. Why?**

*Called `GET /v1/agents/{agent_id}/versions`, got 20 items, expected more.*

Twenty is the default page size for List Agent Versions, the beta Managed Agents endpoint of the Claude API. The optional `limit` query parameter, an int32 number, sets the maximum number of results per page. Leave it out and a page holds at most 20; the highest allowed value is 100.

```bash
curl "https://api.anthropic.com/v1/agents/$AGENT_ID/versions?limit=100" \
    -H 'anthropic-version: 2026-10-21' \
    -H 'anthropic-beta: managed-agents-2026-04-01' \
    -H "Authorization: Bearer $ANTHROPIC_API_KEY"
```

For an agent with more versions than one page holds, take the `next_page` cursor from the response and send it as the `page` query parameter.